Whenever a sign-off is due on the security review in claude.ai, an infrastructure engineer at a brewery inventory startup writes the text and the founder pastes it in. The founder wants to hand over that job without making the engineer an Owner.

A custom role does this. On the Roles settings page under **Organization settings**, the founder opens a custom role's **Admin permissions** tab, sets the **Security posture** row to **Can manage**, and assigns the role to the engineer's group. The engineer can then attest on the Security posture page and clear attestations, but cannot turn the page off.

The engineer's role type on the Members page must be **Custom**. For other role types, such as **User** or **Admin**, custom roles give no access to the page. The row is not available on a HIPAA-ready Enterprise plan.